**A classmate said the student AI course on Claude Academy is built around "the four Ds". I thought those were something like Design, Draft, Debug, Deliver. Is that right?**

No, those aren't the four. In the Claude Academy course AI Fluency for students, the 4D Framework consists of Delegation, Description, Discernment, and Diligence. The course takes that framework and applies it to student life, so that by the end you can use all four Ds in your own AI interactions as a student. Its first section summarizes the four Ds in student contexts, and its second section applies them to learning and career planning.